**Q: I do the books for a few small shops. Am I right that the estimate from Anthropic's tax-season-organizer skill leaves out state tax and things like the home office deduction?**

A: That's correct, and the document says so. The quarterly estimated tax summary from this Small Business plugin skill ends with an assumptions section that bullets every assumption:

- the bracket rate
- the business structure
- state taxes excluded
- the deductible half of self-employment tax included
- deductions not applied: home office, QBI (qualified business income), and depreciation

So the deductible self-employment tax half is counted in the estimate, while those three deductions and state taxes are left out.